A data analyst receives a data quality report from the Claude for Manufacturing plugin and looks for a second copy to download as a web file. He finds none, although a spreadsheet did arrive, and he wonders whether something failed.

Nothing failed. The plugin's house style, `shared/artifact-style.md`, tells its skills: "Do not deliver the page twice." A skill publishes the artifact, which is the HTML page, and never also hands over the same content as a downloadable `.html` file.

One kind of file may ship next to an artifact: a genuinely different deliverable that the skill already promises. The style gives two examples, the XLSX dataset and the pulse's short Operations page. The analyst's workbook qualifies because a dataset is meant to be filtered, pivoted and checked, whereas an `.html` download would only repeat the report.